Everything at a board game publisher is scripted in Python, and the operations lead wants Anthropic told about the company's Amazon S3 bucket from code kept in version control.

The fit is the Admin API for customer-owned storage in Enterprise Frontier Safeguards (EFS, in beta). The Python SDK call creates an External Storage, Anthropic's record of the bucket:

```python
client = anthropic.Anthropic()

storage = client.beta.organization.external_storage.create(
    display_name="Claude retention",
    provider_config={
        "type": "aws",
        "account_id": "111122223333",
        "bucket_name": "acme-claude-retention",
        "region": "us-east-1",
    },
)

print(f"id: {storage.id}")
print(f"status: {storage.status.type}")
```

`provider_config` identifies the bucket. The returned object carries the record's ID in `storage.id` and its state in `storage.status.type`. Before running the script, set `ANTHROPIC_AUTH_TOKEN` to an `org:admin` access token from an account with the admin role, and unset `ANTHROPIC_API_KEY`.